Building software on the Claude API, as opposed to using Claude apps like claude.ai, happens in an organization that is managed at platform.claude.com/settings/organization. No parent organization is required above it, although it may be one of the linked organizations that a parent holds. Anthropic calls this kind a Claude Console organization, after the Claude Console where its administrators manage it.